A developer runs the same eval twice on a Claude app at a reduced effort setting and finds that different cases fail each time. This is the expected shape of results in a cost-reduction search. With shallower thinking, any case that has a thin margin can tip into failure, and which ones tip varies between runs. The lever behind this pattern is lowered effort: it produces failures that move around the eval set instead of staying on fixed cases.